To manage Claude Managed Agents on Amazon Bedrock from Terraform, give the beta Anthropic Terraform provider an AWS region and an AWS account ID, and omit the `organization_id` that the Claude API requires. The configuration must stick to the Amazon Bedrock resource types. The `platform` value that selects this mode is `"bedrock"`, shown here with variables declared elsewhere:

```hcl
provider "anthropic" {
  platform       = "bedrock"
  aws_region     = var.aws_region
  aws_account_id = var.aws_account_id
}
```